**Consent prompts for remotely delivered settings in Claude Desktop**

Reporters at a regional newspaper began asking why Claude Desktop wanted them to approve settings from the company's own configuration server. The administrator had marked that delivery as trusted long ago.

He had used an older key. Claude Desktop can read managed configuration from a bootstrap URL, an address that serves settings remotely. Release v1.40609.0 (2026-08-27) deprecated `trustBootstrapLocalExec` in favor of `trustBootstrapDelivery`, and the old name was accepted until October 7, 2026, 12:00 PM Pacific Time. After the cut-off, the key reads `false`, and each user is asked to consent to bootstrap-delivered values.

The remedy is to replace `trustBootstrapLocalExec` with the current name:

```json
"trustBootstrapDelivery": true
```